Everyone on Sofia's API team needs Claude Code to reach `packages/shared/`. She alone also maintains parts of `packages/web/`, and once in a while somebody has to touch a tooling folder for a single task. She wants to know where each of these grants belongs.

Claude Code has a place for each case. Sibling directories that everyone in the area needs go in the `additionalDirectories` setting, committed in `.claude/settings.json`:

```json
{
  "permissions": {
    "additionalDirectories": ["../shared"]
  }
}
```

For a personal selection or one-off access, the choices are `.claude/settings.local.json` and the `--add-dir` flag at launch. Sofia lists `../web` under the same key in her `.claude/settings.local.json`, which keeps her choice out of the team's committed file. A teammate with a single tooling task edits no settings and runs `claude --add-dir ../tooling` from `packages/api/`.